**When an effective-limit row shows an automatic raise**

A member's effective-limit row in the Claude API reports an automatic raise only when the row's `source` has type `user`, meaning the member's own per-user limit, and that limit currently carries a raise. Such raises exist only on Claude Enterprise members' per-user limits. With any other `source`, or with an unraised per-user limit, the value is `null`. The data is taken from the limit named by `spend_limit_id` and appears as the `auto_raise` field of `spend_summary`.